**Don't want a new Claude Tag credential active across all of Slack. Options?**

There are three, depending on the reach you want. For a single workspace or channel from the outset, connect the service from that place's page rather than from the **Claude's connectors** tab. For a handful of channels, add it from the **Claude's connectors** tab and then restrict it on the connector's page; keep in mind that a service's first credential added from that tab is on everywhere as soon as you save it. To keep it off everywhere until you decide where it applies, add it to a new bundle. All three start in Organization settings > Claude Tag, under **Claude's access**.